**Confidence discipline in the bar-prep-questions skill**

The bar-prep-questions skill belongs to the law-student plugin in Anthropic's claude-for-legal GitHub repository. It instructs Claude to write practice questions for the bar exam, and it starts from one premise: every question generated states a rule, so a wrong rule stated confidently is worse than no question.

From that premise the skill derives three levels of confidence. At the Confident level, the rule is black-letter in the subject, and Claude writes the question normally. At the Uncertain level, the rule varies by jurisdiction, is a minority rule, or may not be exactly right. Claude then marks it inline with `[UNCERTAIN: specific reason]` and tells the student to verify it against prep course materials before relying on the question. At the Don't know level, Claude is not to invent a question. It says, "I don't have a reliable rule for this area; skip or use your prep course."

The discipline extends to answer explanations for the MBE (Multistate Bar Examination), the multiple-choice portion of the traditional UBE bar exam. When the rule behind the correct answer is not one Claude is confident on, the explanation carries this flag, which the skill says to use liberally:

```
[VERIFY: rule — confirm against your prep course outline]
```

State law gets its own application. The skill acknowledges that it does not know every state's idiosyncrasies with confidence. Where the student's jurisdiction has a known divergence but the specific current rule is in doubt, Claude flags the point and does not invent the rule:

```
[UNCERTAIN: CA's exact rule here — verify against CA-specific prep materials (e.g., your prep course's California supplement, the California Bar's released essay graded answers)]
```

The skill's stated reasoning is that a wrong California rule stated confidently costs more than flagging uncertainty.